**The `bedrock-runtime` invoke URL with cURL**

The `/model/{model-id}/invoke` path on Amazon Bedrock's `bedrock-runtime` endpoint generates text from Claude. cURL signs the request with AWS credentials held in environment variables, which `aws configure export-credentials` sets from your AWS CLI configuration. The call needs `--aws-sigv4`, the key pair in `-u`, the session token header and a JSON content type. This request calls Claude Opus 5.6, whose data retention requirement you must meet first.

```bash
eval "$(aws configure export-credentials --format env)"

curl https://bedrock-runtime.us-west-2.amazonaws.com/model/global.anthropic.claude-opus-5-6/invoke \
  --aws-sigv4 "aws:amz:us-west-2:bedrock" \
  -u "$AWS_ACCESS_KEY_ID:$AWS_SECRET_ACCESS_KEY" \
  -H "x-amz-security-token: $AWS_SESSION_TOKEN" \
  -H "content-type: application/json" \
  -d '{
    "anthropic_version": "bedrock-2023-05-31",
    "max_tokens": 1024,
    "messages": [{"role": "user", "content": "Hello, world"}]
  }'
```